Bulk sentiment labeling is the task in Anthropic's end-to-end Python example of a Claude Message Batch. Texts such as "Terrible customer service, never again." each get a request of their own, and the prompt asks for one word: positive, negative or neutral. The text's position in the list supplies the number in its identifier, `custom_id=f"classify-{i}"`. The two strings are produced like this:

```python
items_to_classify = [
    "The product quality is excellent!",
    "Terrible customer service, never again.",
    "It's okay, nothing special.",
]

for i, text in enumerate(items_to_classify):
    custom_id = f"classify-{i}"
    prompt = f"Classify as positive/negative/neutral (one word): {text}"
```